**How to finish a programmatic-access install of an MCP tunnel with Docker Compose**

These steps apply to MCP tunnels on Claude Platform (research preview) after `docker compose run --rm setup` has succeeded. The setup component authenticates through Workload Identity Federation and leaves the tunnel's domain and token in the `data/` directory. Run everything from `mcp-tunnel/`.

First, load the domain into your shell and check it:

```bash
export TUNNEL_DOMAIN=$(sudo cat data/tunnel-domain)
echo "$TUNNEL_DOMAIN"
```

Next, write the configuration for the proxy, the container that passes requests on to your MCP servers:

```bash
cat > config/mcp-proxy.yaml <<EOF
listen_addr: ":8080"
log_level: info
shutdown_timeout: 30s
tunnel_domain: ${TUNNEL_DOMAIN}
tls:
  cert_file: /data/tls.crt
  key_file: /data/tls.key
routes:
  echo: http://hello-mcp:9000
EOF
```

You cannot leave out `tunnel_domain`, since the proxy needs it to cut the domain suffix off each hostname before matching the subdomain against `routes`. The `echo` entry points at the sample MCP server. Swap it for your own routes or add more beside it. The `shutdown_timeout: 30s` line is in the programmatic reference config and absent from the manual one. Compose mounts this file read-only at `/etc/mcp-gateway/config.yaml` in the `mcp-proxy` container, together with `./data:/data:ro`, which is why the TLS paths begin with `/data`.

Finally, load the token and bring the stack up:

```bash
export TUNNEL_TOKEN=$(sudo cat data/tunnel-token)
docker compose up -d
```

No revocation step follows. Workload Identity Federation tokens last 1 hour by default and expire on their own.